**Q: I'm new to the Anthropic Python SDK. What does a request that introduces a tool mid-chat look like?**

Use the beta Messages client with `inline-tools-2026-09-15`, keep one non-deferred tool (one without `defer_loading: true`) in `tools`, and append a system message whose `tool_addition` block wraps a `tool_definition`:

```python
client = anthropic.Anthropic()

response = client.beta.messages.create(
    model="claude-opus-5-6",
    max_tokens=1024,
    betas=["inline-tools-2026-09-15"],
    tools=[{
        "name": "get_weather",
        "description": "Get the current weather for a location.",
        "input_schema": {
            "type": "object",
            "properties": {"location": {"type": "string"}},
            "required": ["location"],
        },
    }],
    messages=[
        {"role": "user", "content": "How many orders shipped yesterday?"},
        {"role": "system", "content": [{
            "type": "tool_addition",
            "tool": {
                "type": "tool_definition",
                "definition": {
                    "name": "db_query",
                    "description": "Run a read-only SQL query against the analytics database.",
                    "input_schema": {
                        "type": "object",
                        "properties": {"sql": {"type": "string"}},
                        "required": ["sql"],
                    },
                },
            },
        }]},
    ],
)

for block in response.content:
    if block.type == "tool_use":
        print(block.name, block.input)
```

After that message, `claude-opus-5-6` can call `db_query` just as it would a tool listed in `tools`. A call arrives as a `tool_use` block with the tool's `name` and `input`.